**My chat history grows every turn. Who moves the cache marker?**

*I'm building a chatbot on the Claude Messages API and was about to write code that shifts `cache_control` to the newest message each turn. Is that necessary?*

Not if you use automatic caching, enabled by one top-level `cache_control` field (unavailable on Amazon Bedrock `bedrock-runtime`). The breakpoint, which marks the end of the cached prefix, advances to the last cacheable block of each request.

Suppose the first request holds the system prompt, User(1), Asst(1) and User(2). All of it is written to cache. The second request appends Asst(2) and User(3): System through User(2) is read from cache, and just those two new messages are written. A third request reads through User(3), then writes Asst(3) and User(4). You never edit a marker.